**Q: I just started using the privacy plugin from Claude for Legal, and the impact assessments it writes look nothing like the ones my team does. They seem kind of generic. Did I miss a step?**

Most likely you skipped a document during setup. In the `privacy-legal` plugin of Anthropic's claude-for-legal repository, a generated privacy impact assessment (PIA) takes its format from the seed PIA, which is the reference PIA you supply during setup. If none was provided, the plugin falls back to a generic structure. To fix it, pick a PIA you're happy with and re-run setup with it as the reference:

```
/privacy-legal:cold-start-interview
```

That seed PIA is where the house format used by `/privacy-legal:pia-generation` comes from.